`load_data` starts contextual ingestion on a `ContextualVectorDB`, the Python class in the Claude Cookbook contextual retrieval guide (September 13, 2024) that has Claude describe each chunk before it is embedded. The guide names its database `my_contextual_db` and passes five worker threads. A higher `parallel_threads` value finishes sooner, and a lower one suits anyone worried about reaching the API rate limit.

```python
with open("data/codebase_chunks.json") as f:
    transformed_dataset = json.load(f)

contextual_db = ContextualVectorDB("my_contextual_db")
contextual_db.load_data(transformed_dataset, parallel_threads=5)
```